**Configuration error in Claude Code**

A Configuration error is the report Claude Code gives when it can't parse `~/.claude.json`, the file where the global config options are saved. Claude Code copies the broken file to this location:

```text
~/.claude/backups/.claude.json.corrupted.<timestamp>
```

The error concerns `~/.claude.json` specifically. Invalid JSON in a user, project, or local settings file, such as `~/.claude/settings.json`, is reported under a different name, Settings Error.